**Refactoring note: generating repository resources from a list (Claude Managed Agents, Ruby SDK)**

Our session setup began with one hand-written hash. In Claude Managed Agents (`client.beta` in Ruby), a GitHub repository is mounted by listing it under `resources` when the session is created:

```ruby
resources = [
  {
    type: "github_repository",
    url: "https://github.com/org/repo",
    mount_path: "/workspace/repo",
    authorization_token: "ghp_your_github_token"
  }
]
```

When the work grew to cover a frontend and a backend, the array needed one such hash per repository. Rather than copy the block, we now build it from the names:

```ruby
github_token = "ghp_your_github_token"

resources = %w[frontend backend].map do |name|
  {
    type: "github_repository",
    url: "https://github.com/org/#{name}",
    mount_path: "/workspace/#{name}",
    authorization_token: github_token
  }
end

session = client.beta.sessions.create(
  agent: agent.id,
  environment_id: environment.id,
  async_tools: {type: "enabled"},
  vault_ids: [vault.id],
  resources: resources
)
```

The loop keeps two properties of the hand-written version. Each repository gets its own mount path, `/workspace/frontend` and `/workspace/backend`, and each hash carries an `authorization_token`, even though both use the same value here.

One thing deliberately stayed out of the loop. The agent also talks to GitHub's MCP server, and the credential for that server is kept in a vault, a credential container that the session attaches through `vault_ids: [vault.id]`. The repository token goes in the resource hash and the MCP credential goes in the vault, so the create call shows both `resources:` and `vault_ids:`.

The `agent` and `environment` objects are created once in setup and referenced by stored ID; only the session is created per job.